Binder Gauntlet's declared use case template, in Anthropic's anthropics/life-sciences repository, says who does the work and where it runs. Named protein engineers, computational biologists and structural biologists use the program's model from Claude Code to drive open-source protein-design and structure-prediction software. The compute is under the organisation's control, and the sessions are interactive, with GPU steps running as batch jobs. A bracket offers three options for that compute: a Kubernetes cluster with GPU nodes in the organisation's own tenant, an on-premises Slurm cluster, or GPU workstations.